The customer briefing that follows linking an Enterprise Frontier Safeguards (EFS) workspace to a customer-held bucket covers four points:

1. Anthropic won't notify them of a Safety Case and you can't respond for them, so they set up alerts for new files and answer with a response file.
2. New objects may take a while to appear in their bucket.
3. If they need more time on a case, they tell you before its 7-day response period ends.
4. On Claude Platform, their Transcripts exclude your system prompt, tool definitions, MCP server definitions and output schemas.